**`pass` and `warn`: the results that clear a plugin version**

`pass` and `warn` are the two content scan results in Claude Platform's Plugins API that let a plugin version go ahead. Treat any other result, such as `errored` or `completed` with `fail` or `unknown`, as the scan blocking the version. Do the same for a scan that still reads `processing` at a time limit you choose yourself, for example 15 minutes. A result can change between reads, and when a later read returns something different, the later result is the one to act on.